**Q: What does Claude have to do with Agent Mode in Excel?**

Claude powers Agent Mode natively inside Microsoft Excel, according to Anthropic. The feature serves Microsoft 365 Copilot customers, who can use it to build, edit, and analyze workbooks side by side with Copilot. Anthropic mentioned this in its article "Advancing Claude for Excel and PowerPoint," in the discussion of deployment flexibility. There it appears in addition to the two ways of reaching the Claude for Excel and Claude for PowerPoint add-ins, which are a Claude account or an existing LLM gateway.